**Questions and Answers on the Tropic Plugin for Claude**

*Where is Tropic listed, and how is it added?*
Tropic is in the plugins part of the Claude marketplace on claude.com. The listing has an "Add to Claude" option, which is the way to connect Tropic to Claude.

*How does Tropic describe its purpose?*
The tagline on the listing reads "Save money on Software + AI contracts".

*What does a user gain by connecting it, according to Tropic's listing?*
The listing says: "Connect Tropic to Claude to benchmark your pricing against $18B+ in verified technology transactions." Benchmarking means comparing one's own prices with a reference set. The pricing in question is for software and AI, and the reference set that Tropic claims exceeds $18 billion.

*How many tools come with the listing?*
There are 14 tools, which are named functions made available to Claude. In the order that the listing gives them, they are:

1. `get_supplier_intelligence`
2. `get_negotiation_playbook`
3. `run_price_benchmark`
4. `list_supplier_products`
5. `get_server_status`
6. `query_contract_documents`
7. `create_manual_benchmark_request`
8. `list_price_benchmarks`
9. `get_price_benchmark`
10. `list_contracts`
11. `list_expert_insights`
12. `list_market_insights`
13. `list_redundant_spend`
14. `get_redundant_spend`

*Is there a pattern in the tool names?*
Every name opens with a verb. Six of Tropic's tools begin with `list_`, five begin with `get_`, and the remaining three begin with `run_`, `query_` and `create_`.